**I used this message thread moments ago, so sending an async tool's late result can't fail with "thread not found", can it?**

It can. In the Claude Messages API, a continue request (any request on a thread after the first) that sends an async tool result can return a 404 error with the code `thread_not_found`, even on a thread that you have just used. Recent activity doesn't rule it out.

Some threads don't accept late results at all, and this error is the only thing that tells you so. A late result is one sent for a call that was earlier reported as still running. Plan for `thread_not_found` each time you send one, and keep your own copy of the conversation so that you can replay it in a new create request.